The Claude Academy lesson "Designing assignments for AI Fluency," part of the Teaching AI Fluency course, names three key principles for effective AI Fluency assignments. They are authenticity, iteration and pedagogical transparency. The first concerns mirroring real-world AI collaboration, the second concerns opportunities for refinement that showcase growth, and the third concerns clarity that the collaboration process is assessed along with outputs.